Owen builds a mobile game on his own and finds himself pressing "yes" to approval prompts without reading them. He knows the habit defeats the purpose of the prompts, yet he does not want to sit and evaluate every routine step.

Auto mode in Claude Code lets Claude make permission decisions on his behalf. Classifiers evaluate each action before it runs. Safe operations are approved automatically, while risky ones still get flagged, so Owen should expect some interruptions to remain. His attention goes to the flagged actions instead of the routine ones.

Changing modes does not require a restart. Pressing Shift+Tab switches permission modes at any time during a session. Owen can move into auto mode for a stretch of ordinary refactoring and press Shift+Tab again to select a different mode before touching his release scripts.